`variant.JSON.Input.Raw()` returns the raw JSON input of an `anthropic.ToolUseBlock`, the content block that requests a tool call, in the Anthropic Go SDK. A program switches on the tool's name, unmarshals that input into a struct, runs its own matching function (`GetCoordinates` here), marshals the response, and wraps it for the Claude API with `anthropic.NewToolResultBlock`.

```go
switch variant := block.AsAny().(type) {
case anthropic.ToolUseBlock:
	var response interface{}
	switch block.Name {
	case "get_coordinates":
		var input struct {
			Location string `json:"location"`
		}
		err := json.Unmarshal([]byte(variant.JSON.Input.Raw()), &input)
		if err != nil {
			panic(err)
		}
		response = GetCoordinates(input.Location)
	}

	b, err := json.Marshal(response)
	if err != nil {
		panic(err)
	}
	toolResults = append(toolResults, anthropic.NewToolResultBlock(block.ID, string(b), false))
}
```